**Porting automatic resuming to another language**

Moving automatic continuation of paused Claude turns between Anthropic SDKs means changing two names. Requests through `client.beta().messages()` pair with `BetaAutoResumeInterceptor` in Java and `beta_max_resumes()` in Rust. Requests through `client.Beta.Messages` pair with `betaresumption.WithResumes()` in Go and `BetaAutoResumeHandler` in C#. Requests through `client.beta.messages` pair with `betaAutoResumeMiddleware()` in TypeScript and `BetaAutoResumeMiddleware` in Python. PHP's beta messages interface is `$client->beta->messages`. The listed helpers all automate Resumable Messages, a Claude API beta.